Fixed instructions and a lengthening dialogue can be cached by different means in a single Claude request. The instructions go in a `system` array as a text block with a marker, while a field at the root of the body follows the messages:

```json
{
  "model": "claude-opus-5-6",
  "max_tokens": 1024,
  "cache_control": { "type": "ephemeral" },
  "system": [
    {
      "type": "text",
      "text": "You are a helpful assistant.",
      "cache_control": { "type": "ephemeral" }
    }
  ],
  "messages": [{ "role": "user", "content": "What are the key terms?" }]
}
```

The inner marker is an explicit cache breakpoint. The outer one is automatic caching, unavailable on Amazon Bedrock (`bedrock-runtime`).